Having read his growth brief, pet-store owner Victor wonders what to ask for next and which words to use. The marketing-monday skill in Anthropic's Small Business plugin ends with a closing offer. Claude gives one line on what was delivered, covering the week's headline and the three actions. It then offers the single most relevant next step with its exact trigger phrase, usually "win back quiet customers" (`/reactivate`) when the quiet-customer list is worth working. It may add at most two others from the table of the router, the plugin component that picks skills, such as "what should I promote?" (`content-strategy`) or "who should I call?" (`lead-triage`). Three offers is the maximum, and anything Victor already declined this session is never offered again.